**Firefox Control: Browser Access for AI Assistants over MCP**

Firefox Control is a plugin in the Claude marketplace for controlling Mozilla Firefox. Its marketplace listing sums it up in one line: "Control Mozilla Firefox: tabs, history and web content (privacy aware)". The phrase "privacy aware" is the listing's own description of the plugin.

Technically, Firefox Control is an MCP server. MCP stands for Model Context Protocol, and Firefox Control uses a local MCP connection to give AI assistants access to the browser. That access covers four areas:

1. Tab management, meaning work with the browser's tabs.
2. Browsing history.
3. Page search.
4. The text content of webpages.

Webpage content carries a condition. Before Firefox Control accesses any of it, the user must give explicit consent, and that consent is required for each domain. Permission for one site therefore does not stand in for permission for a different site. The consent is handled through browser-side permissions, so the user grants it within Firefox.

Two features of the design relate to the listing's "privacy aware" label. The MCP connection between the assistant and the browser is local, and access to webpage content depends on the user's explicit, domain-by-domain approval in the browser.